Capping spend for an agent depends on which Claude Platform API runs it. A developer building on Claude Managed Agents uses session budgets for that purpose. Someone who has moved over from the Messages API may look for the advisory token allowance that Claude paces its agentic loop against, the beta feature named task budgets, but that feature is unavailable in Managed Agents.